When no one has confirmed whether suspect parts are already installed at a customer, a nonconformance report should record that uncertainty rather than leave the location out, since an omitted location reads as "no parts there" rather than "not checked." The way to record it is to pair two values in the containment entry:

```yaml
qty: 0
checked: false
```

Here `checked: false` means not verified, which is different from zero. The fictional sample NCR in the claude-for-manufacturing plugin's NCR contract (repository anthropics/claude-plugins-official) demonstrates this with its `installed_at_customer` entry.